Priya maintains three repositories and starts Claude Code tasks that keep running while she works elsewhere. One task asks before editing files, another uses a different model, and she can't tell why they differ.

These tasks are background sessions, full Claude Code conversations that run without a terminal attached. She manages them in agent view, a research preview opened with `claude agents`. A background session takes its settings, provider, permission mode, model, and effort from where and how it was dispatched.

To explain a difference, Priya checks two things. The first is where the session started: the directory it runs in supplies its settings, and the dispatching shell supplies its `PATH` and cloud provider selection. The second is how it started: backgrounding with `/bg` or `←`, running `claude --bg`, or dispatching from an agent view opened with flags such as `--model`, `--effort`, or `--permission-mode`.